**Q: I'm taking inventory of our API keys. Which scopes might let someone read the flagged messages behind a Safety Case?**

Check two scopes on Claude Platform: `read:org_audit` and `read:compliance_user_data`. In some organizations, keys with either scope can read the flagged messages of Safety Cases, the cases that Anthropic sends and the beta Safety Cases API exposes. This doesn't hold in every organization.

Reach matters as well. Some of these keys can read the flagged messages of every organization under their parent organization, and not just their own organization's. If your organization has a parent, your inventory should account for keys with these scopes in the wider organization tree.